A developer lets an improvement loop for a Claude-powered travel itinerary planner run unattended on a server, with no chat window open. He wants somewhere to look later that shows how each attempt did, and has been thinking of scripting his own summary spreadsheet.

The `/claude-api hillclimb` eval loop already produces this. After every round of changing the app and re-running the fixed eval, a status table is written at the top of a file called `narrative.md` and kept current. That table is the per-round record, with one row for each round covering the change, the scores and the costs. Because it lives in a file, it exists on disk even when the run is headless, meaning no interactive conversation is there to receive updates. He can open `narrative.md` on the server and find the table first, updated through the most recently recorded round.